**We generate Claude batch payloads from a template that changes often. What's a sensible preflight step before each big submission?**

Take a request built from the new template and send its parameters to the regular Messages API first, to confirm that the shape is right. The reason is timing. The Message Batches API validates each request's `params` object (its Messages API parameters) asynchronously, and it returns validation errors when processing of the entire batch has ended. A template bug therefore stays hidden until the batch is over.

Add a second check for the few parameters that the Messages API accepts but batches don't. `stream: true`, `speed`, `fallbacks` and `max_tokens: 0` are among those that return a validation error inside a batch request.